**We only care about one presenter's camera feed. What calls let a Zoom Meeting SDK bot subscribe to just that person's video?**

Three calls do it in the meeting-bots guide from the partner-built Zoom plugin for Claude. First obtain the renderer helper with `GetRawdataRendererHelper()`. Next set the resolution, which the guide sets to `ZoomSDKResolution_720P`. Finally subscribe with the user's ID, the video data type and a delegate:

```cpp
auto* pVideoHelper = GetRawdataRendererHelper();
pVideoHelper->setRawDataResolution(ZoomSDKResolution_720P);
pVideoHelper->subscribe(userId, RAW_DATA_TYPE_VIDEO, new VideoRawDataDelegate());
```

`VideoRawDataDelegate` is your subclass of `IZoomSDKRendererDelegate`, the class whose `onRawDataFrameReceived` callback receives the frames. `userId` identifies the participant you want.